**Q: Today we store each customer's Claude API key and run batch jobs and agents with it. If we switch them to Linked billing, does all of that still land on their bill?**

Some of it lands on yours. Under Linked billing in the Claude Platform OAuth beta, three features can't bill a customer: Message Batches, Claude Managed Agents, and billable code execution. After the move, you pay for any use of them, so price that in before you stop using a customer's key.

One more condition matters. If Anthropic has limited your organization to billing customers, those three features aren't available to it at all, and your batch jobs and agents couldn't run there.